**Slides that state findings and figures**

"Margin below 40%" gives a threshold where "margins decline" gives none, and "●●● $160B" includes the underlying number that a bare "●●●" rating omits. In the same way, the title "Scale leaders pulling away from niche players" states an insight, while "Competitive Analysis" only labels the slide. The first form in each pair is the required one, along with genuine chart objects in place of text tables styled as charts. These are design rules from Anthropic's `competitive-analysis` skill in the anthropics/financial-services repository.